**Workflows paused at a usage limit in Claude Code 2.1.327**

A workflow in the Claude Code terminal can be paused when it reaches a usage limit. Version 2.1.327, released November 17, 2026, changed such a workflow to stay paused after a login. The pause lasted until one of two things happened: the earlier login returned, or the user typed a prompt.